Every morning a programmer retypes the same reminders about naming style and code comments before getting to the day's actual request. She would like to state them once and stop repeating herself.

Anthropic's guide "Best practices for prompt engineering for 2026" draws a line between instructions that belong to one prompt and instructions meant for all of a person's work. Its recommendation reads: "For instructions you want applied to every session rather than every prompt, move them into CLAUDE.md files, skills, or other steering methods."

She can sort her reminders by that test. The naming and comment conventions apply to every session, so they move into a CLAUDE.md file, a skill or another steering method. A request about today's bug stays in the prompt. The guide adds that this shift toward context engineering doesn't diminish the importance of prompt engineering.